**Streaming from the Claude Messages API: which event tells me about a refusal?**

The `message_delta` event. Its `delta` object carries both `stop_reason`, which is `"refusal"` for a declined request, and `stop_details`, the object with fields such as `category` and `explanation`.

Since a refusal can occur partway through the output, you may have received content blocks before you learn of it. Those blocks are incomplete and should be discarded, and any tool call among them shouldn't be run. Read `delta.stop_reason` from `message_delta` before you act on what was streamed.